**How do I get Claude into a Slack channel? My /invite got rejected.**

Check where you typed it, because Slack rejects `/invite` when it is sent from inside a thread. Go to the channel's main message box and run:

```text
/invite @Claude
```

There is a second route as well: mention `@Claude` in a message, and Slack will prompt you to add it. One of these steps is necessary because Claude Tag, which is Claude working in your Slack workspace, operates only in channels that Claude has been added to. Each channel where you want to hand Claude work needs Claude added first.